**Q: Does the clinical-trial-protocol skill put clotting tests and urinalysis into every protocol's lab schedule?**

No. In protocol Section 8.2 (Safety and Other Assessments), Anthropic's clinical-trial-protocol skill includes coagulation tests (PT/INR and aPTT) and urinalysis only if they are relevant. The tests it specifies without that condition are a complete blood count with differential, for which fasting is not required, and a comprehensive metabolic panel, with creatinine clearance calculated by the Cockcroft-Gault equation. The protocol should specify whether fasting is required for glucose. Disease-specific labs such as thyroid function, cardiac biomarkers or tumor markers sit alongside these, and the reference ranges are the local lab's normal ranges.